`rooms.md` is the Zoom Rooms API reference inside the rest-api skill of the Zoom plugin, a partner-built Claude plugin in the anthropics/knowledge-work-plugins repository on GitHub. It groups endpoint operations under tags, and three of those tags are Zoom Rooms Devices with 2 operations, Zoom Rooms Location with 10 and Zoom Rooms Tags with 7. Every path it lists is relative to one base URL:

```
https://api.zoom.us/v2
```

The file mirrors the official Zoom API Hub OpenAPI document for the Rooms product area.